**Q: Do I come out of Claude Academy's scientist course with anything I can keep using, or is it all theory?**

You build three things in AI Fluency for Scientists (beta). The first is a workspace where Claude already knows your research, so you stop explaining it each time. The second is an agent, an AI that carries out a workflow you hand over, which finds the new papers in your field and reports to you every week. The third is a five-task benchmark, meaning a set of five test tasks that shows whether a new model is better at your own work. Most lessons are hands-on exercises in Claude rather than theory.